**Suppose I never touch the tool runner in Anthropic's SDK. Which chores land on me when Claude uses tools?**

Three of them: handling Claude's tool calls, handling the tool results, and managing the conversation. You write and maintain all of that yourself in a manual loop. The tool runner, a beta feature of Anthropic's SDKs, exists to lift that burden. It takes over the agentic loop (the cycle of running requested tools and continuing the exchange with Claude), along with error wrapping and type safety. One caveat applies in TypeScript: tools built with `betaTool()` don't get runtime validation of Claude's input. Doing the work by hand is still the right call when you need human-in-the-loop approval, custom logging or conditional execution.